**Onboarding conversation: a TypeScript worker with no polling loop**

*A new engineer reads the service that executes tools for a self-hosted Claude Managed Agents environment.*

**New engineer:** I expected `EnvironmentWorker` with `.run()`. What claims work here?

**Maintainer:** An always-on loop is one option. This service is woken by a webhook registered for `session.status_run_started`. Each verified delivery triggers a drain, which empties the environment's work queue and services what it claims.

```typescript
async function drain() {
  for await (const work of client.beta.environments.work.poller({
    environmentId,
    environmentKey,
    blockMs: null,
    reclaimOlderThanMs: 2000,
    drain: true,
    autoStop: false,
  })) {
    await client.beta.environments.work.worker({ workdir }).handleItem({
      workId: work.id,
      environmentId,
      sessionId: work.data.id,
      environmentKey,
      workSecret: work.secret,
    });
  }
}

function handle(body: string, headers: Record<string, string>) {
  const event = client.beta.webhooks.unwrap(body, { headers });
  if (event.data.type !== "session.status_run_started") return { status: "ignored" };
  drain().catch(console.error);
  return { status: "accepted" };
}
```

**New engineer:** Which line does the verifying?

**Maintainer:** `client.beta.webhooks.unwrap(body, { headers })`. It verifies the delivery and returns the parsed event. The Python SDK's equivalent is `client.beta.webhooks.unwrap(raw.decode(), headers=headers)`, and the Python client takes its signing key from `ANTHROPIC_WEBHOOK_SIGNING_KEY`.

**New engineer:** `drain()` has no `await` in front of it. Is that a bug?

**Maintainer:** It is a detached promise on purpose. The session run takes longer than the webhook delivery timeout, so the handler acknowledges first. The process then has to stay up until the promise settles.

**New engineer:** Why is `autoStop` false? Stopping finished work sounds useful.

**Maintainer:** The stop still happens. Auto-stop makes the poller post a stop signal, but `handleItem` already force-stops the item it services. Whenever poller items go to that handler, the poller's auto-stop is turned off.